**I'm about to add unit tests for a module that calls Claude through `@anthropic-ai/sdk`. Any Jest requirements to know first?**

Two of them. The Anthropic TypeScript SDK supports Jest from version 28 onward, and the tests have to run in Jest's `"node"` environment. The `"jsdom"` environment is not supported at this time. Check your installed Jest version first and upgrade if it's 27 or older. Then look at which environment your configuration selects. In a project whose UI tests rely on `"jsdom"`, arrange for the tests that exercise the SDK to run under `"node"` instead, since a new enough Jest version alone doesn't make `"jsdom"` a supported setup.